An app built on the Claude SDK's tool runner can hit a refusal, attempt a retry on a fallback model, and see that retry fail. The cause is message threads: they are the tool runner's default, and a request continuing a thread cannot be retried successfully by the middleware involved. That middleware is client-side fallback, in beta on the Messages API, whose job is to move refused requests to the next model you named.